**Are leftover workspace volumes safe during an upgrade?**

*We're on 0.16.0 of self-hosted Claude Managed Agents on Kubernetes. Some deleted sessions still have files on their volumes. I figured I'd grab those after upgrading.*

Grab them before. An upgrade from 0.16.0 or earlier on Kubernetes can permanently delete the `/workspace` volumes of sessions that were deleted, and also those of sessions that were lost in a restore. To keep the files, copy them while the old release is still running. You find the affected sessions in the log of the dispatcher, the component that manages an environment's sandboxes. Then you copy the files you need from those sessions' volumes with your own Kubernetes tools.